Tomás runs infrastructure for a small hospitality booking site. He wants Claude Code to do a check in the cloud only when his own tooling asks for it, and he nearly skipped the feature that does this because its name suggested a fixed timetable.

Despite the name, a cloud scheduled task in Claude Code doesn't need a schedule. The task is a saved prompt, repositories, and connectors, and it runs on whichever triggers it has. With only an API trigger, it runs when Tomás calls its endpoint, using an HTTP POST with a bearer token. With only a GitHub trigger, it runs when a matching repository event occurs, such as a pull request or release. Tomás attaches just the API trigger. The feature, formerly called routines, is in research preview.